A maintainer has inherited a booking application whose pages fall apart on small screens. The causes are scattered through many style files, and pasting them one at a time into a chat window would hide how they relate.

For responsive issues that span multiple stylesheets or affect an entire application, Anthropic's article "Build responsive web layouts" presents Claude Code, a command-line tool, as a systematic refactoring partner. The article contrasts it with browser-based tools on three points. Claude Code explores the project's file structure. It identifies viewport-specific problems (faults that appear only at certain screen widths) across multiple files. And it proposes fixes that maintain the existing architecture.

To use it, the maintainer installs it, launches it in the project, and describes the layout issues:

```
npm install -g @anthropic-ai/claude-code
claude
```